Defined terms used inconsistently, cross-references that are broken, gaps in the numbering scheme, and one party appearing under different names are all problems you can ask Claude to look for in an open Word document. Anthropic groups these requests under document QA and consistency, a use case of Claude for Word. That add-in for Microsoft Word is generally available on Pro, Max, Team, and Enterprise plans. A final client deliverable still needs human review after such a check.